Prompt leak protection for Claude involves a trade-off between two factors. The first is the risk that a leak exposes sensitive information. The second is the impact on model performance that comes from the added complexity of the protection. The evaluation set of the Claude Cookbook's retrieval augmented generation guide (July 2, 2024) names these as the two things to weigh when deciding whether to add such protection.